**Q: Asked the plugin analytics endpoint for today's numbers and got an error. How fresh is this data?**

Expect roughly a 1-day lag, though it varies by query. On the Claude API's beta `GET /v1/organizations/analytics/plugins` endpoint, the `date` parameter picks one UTC day in YYYY-MM-DD format. If you ask for a day that is too recent, the error message names the latest day available, so you can retry with that value.

```
GET /v1/organizations/analytics/plugins?date=2026-02-10
```

There is also a lower bound: `date` can be no earlier than 2026-01-01. Figures may be revised by a few percent over the following days, so numbers pulled as soon as they appear can differ slightly from a later pull of the same day.